**The `mcp__<server>__<tool>` rule format**

`mcp__<server>__<tool>` is the form of a `permissions.allow` rule that skips Auto mode classifier review for one connector tool in Claude Desktop on 3P, as in `mcp__tickets__create_ticket`. Take `<server>` from the `name` of the server's `managedMcpServers` entry and `<tool>` from the tool's name. In both names, replace each character that isn't an ASCII letter or digit, `_`, or `-` with `_`, so `Ticket Tracker` becomes `Ticket_Tracker`. The server's other tools aren't covered. Matching is by name, so the rule also covers a same-named tool on a user's own MCP server with the same server name.